**We started with a cloud environment in the Claude API and now want it self-hosted. I figured I'd send a self-hosted config in an update and be done. Right?**

That won't work. The `config` parameter of the beta Update Environment method (`POST /v1/environments/{environment_id}`) accepts a `BetaCloudConfigParams`, a `BetaSelfHostedConfigParams` or null, so both kinds of environment can be updated through it. An environment's type, however, is fixed when the environment is created. If the `config.type` you send differs from the stored type, the Claude API rejects the request with HTTP 400 and the error code `invalid_config_type_change`. For your environment, whose stored type is `"cloud"`, an updated `config` has to remain a cloud config.